**`events.send` while tool calls remain unanswered**

`events.send` (`client.beta.sessions.events.send` in the Python SDK) posts events to a Claude Managed Agents session. A chat client uses it for each user message at the moment the message is entered, provided that the session has async tools. Open tool calls are no reason to hold a message, because async tools let the agent keep working and answer messages while calls run. The client reads user input outside the loop that consumes the stream, so sending does not depend on what that loop is doing.